**Q: I've been putting everything in CLAUDE.md, including our release steps, hoping to kick them off from there. How do I decide what goes in that file and what goes in a Claude Code skill?**

CLAUDE.md can't trigger workflows, so the release steps should move to a skill. The two load differently: CLAUDE.md loads automatically in every session, while a skill loads on demand and can start a workflow when you type `/<name>`.

Keep in CLAUDE.md whatever Claude should always know: coding conventions, build commands, project structure, and "never do X" rules. Use a skill for reference material that Claude needs only sometimes, such as API docs or style guides, and for workflows you trigger, such as deploy, review, or release.